**`BetaAnalyticsClaudeTagCategory` (Claude API, beta organization Analytics)**

`BetaAnalyticsClaudeTagCategory` is a type in the Claude API's beta organization Analytics API that takes one of five string values. In alphabetical order they are `"dm"`, `"engaged"`, `"monitoring"`, `"proactive"` and `"scheduled"`. The one-line definition in the reference shows the first three followed by "or 2 more"; the two remaining values are `"proactive"` and `"scheduled"`.

```
BetaAnalyticsClaudeTagCategory = "dm" or "engaged" or "monitoring" or 2 more
```